**Checking a Zoom transcription integration before deep debugging**

A developer whose Zoom Scribe transcription integration is misbehaving can rule out the common setup problems first: wrong product, bad credentials, wrong mode, broken storage or webhook inputs, or an unsettled post-processing contract. A few quick probes and a symptom-to-cause decision tree follow those checks. This sequence is written down as the Scribe 5-Minute Preflight Runbook, found at `partner-built/zoom-plugin/skills/scribe/RUNBOOK.md` in the anthropics/knowledge-work-plugins repository on GitHub. It belongs to the `scribe` skill of the partner-built Zoom plugin for Claude and is meant for use before any deeper debugging starts.